When members of a Claude Enterprise organization are barred from asking for one particular directory connector in claude.ai, the thing barring them is a Connector Request Block. Code that reads blocks through the beta Connectors API will find no separate block identifier on the object, because none exists. To tell one block from another, it uses the blocked connector's `directory_connector.id` value.